**Sending Claude Code spans somewhere other than the shared endpoint**

To route Claude Code's beta trace spans to their own address, such as `http://localhost:4318/v1/traces`, set `OTEL_EXPORTER_OTLP_TRACES_ENDPOINT`, which wins over `OTEL_EXPORTER_OTLP_ENDPOINT`. To switch spans to `grpc`, `http/json` or `http/protobuf`, use `OTEL_EXPORTER_OTLP_TRACES_PROTOCOL`, which takes priority over `OTEL_EXPORTER_OTLP_PROTOCOL`. A trace-specific authentication header goes in `OTEL_EXPORTER_OTLP_TRACES_HEADERS` and is combined with whatever `OTEL_EXPORTER_OTLP_HEADERS` holds. Where managed settings apply, a developer's per-signal endpoint or credentials may be stripped when Claude Code starts.

```bash
export OTEL_EXPORTER_OTLP_ENDPOINT=http://localhost:4317
export OTEL_EXPORTER_OTLP_TRACES_PROTOCOL=http/json
export OTEL_EXPORTER_OTLP_TRACES_ENDPOINT=http://localhost:4318/v1/traces
```